Claude Models on Google Cloud (Google managed), the Claude offering that Google operates within Agent Platform, has prerequisites that come before the first API call. One is a Google Cloud project that is able to use Agent Platform. Another applies to local development: the gcloud CLI, Google Cloud's command-line tool, has to be installed.